A construction company has finished a project, and the site coordinator asks whether disconnecting Claude from the project's Slack room will wipe the crew's conversation. It will not. Remove Slack Channel, in Anthropic's beta Organization API, takes a channel out of Claude Tag and leaves the channel in Slack and its messages unchanged:

```
DELETE /v1/organizations/claude_tag/slack_channels/{id}
```

What it deletes is on the Claude Tag side, in two stages. The channel's stored settings and its Bundle Targets go at once. Then, in the background, the removal deletes the channel's sessions together with their transcripts, its memory, its routines and the artifacts published from it. None of these can be restored, so the coordinator should be sure the team no longer needs them before the request is sent.